`policy/mln1783722.txt` and `policy/ncci-policy-ch1.txt` are the two policy text files that the anthropics/healthcare fraud-detection skill uses when adjudicating findings from detector D2, the detector fed by NCCI Procedure-to-Procedure edits. The first is the MLN document on modifier 59, and the second is NCCI Chapter 1. Both originate as CMS PDFs at `cms.gov/files/document/<slug>.pdf`. Their cadence is static, although the documents are occasionally renumbered.